# Upgrade checklist: Claude Code variables whose name, meaning or default changed

Search shell profiles and the `env` key of `settings.json` files for these environment variables when moving Claude Code to a newer version.

- [ ] **`ENABLE_PROMPT_CACHING_1H_BEDROCK` is deprecated.** Replace it with `ENABLE_PROMPT_CACHING_1H`, which requests a 1-hour prompt cache TTL (time to live) in place of the default 5 minutes, with 1-hour cache writes billed at a higher rate. In a Claude apps gateway session the deprecated name has no effect, and that holds even when the gateway sends requests to Amazon Bedrock.

- [ ] **`FORCE_HYPERLINK` reads three words differently from v2.1.314.** Earlier versions enabled hyperlinks for `false`, `no`, and `off`. From v2.1.314 those values behave like `0`: every hyperlink becomes plain text, including the footer PR or merge request badge and long sign-in URLs. Use `0` for plain text and `1` for clickable links.

- [ ] **`MCP_DISCOVERY_CACHE_MAX_STALE_S` has a lower default and a cap from v2.1.238.** It is the oldest, in seconds, that an entry in the MCP (Model Context Protocol) discovery cache may be. At a start where the entry exceeds it, Claude Code throws the entry away and connects the server at startup, just as when the cache is off. The default was 86400 (24 hours) with no cap; it is now 14400 (4 hours), capped at 7 days.

- [ ] **`MCP_DISCOVERY_CACHE_STRIKES` needs v2.1.238 or later.** An entry older than `MCP_DISCOVERY_CACHE_TTL_S` at startup is refreshed in the background. This variable, default 1, is the number of consecutive refresh failures after which the entry is discarded and the server is connected at the next start. Raise it on machines whose connection drops now and then.